Having enabled server-side condensing of long chats in a genealogy research assistant, a developer wonders how to annotate the history array and how to pull out a plain string for the chat bubble without resorting to casts.

Compaction is a beta Claude API feature (Fable / Mythos 5/5.1/5.2, Opus 4.6+, and Sonnet 4.6+) that summarizes earlier context once input tokens reach a trigger, 150K by default. It is called through `client.beta.messages.create` in the TypeScript SDK (`@anthropic-ai/sdk`), and the surrounding code uses the beta types. The history is `Anthropic.Beta.BetaMessageParam[]`, and a type guard naming `Anthropic.Beta.BetaTextBlock` finds the reply text.

```typescript
const messages: Anthropic.Beta.BetaMessageParam[] = [
  { role: "user", content: "Help me organize these parish records." },
];

const response = await client.beta.messages.create({
  betas: ["compact-2026-01-12"],
  model: "claude-opus-5-6",
  max_tokens: 16000,
  messages,
  context_management: { edits: [{ type: "compact_20260112" }] },
});

messages.push({ role: "assistant", content: response.content });

const text =
  response.content.find(
    (b): b is Anthropic.Beta.BetaTextBlock => b.type === "text",
  )?.text ?? "";
```

The `?? ""` covers a response with no text block, while the `push` preserves any `compaction` block for later requests.